Handing an AI a specific task with instructions is different from shaping what the AI knows and how it behaves. Claude Academy's course "AI Fluency: Framework & Foundations" separates the two. Having the AI complete particular tasks as instructed is Automation, while establishing its knowledge and patterns of behavior, beyond merely giving it tasks, is Agency.